Seven steps take a Zoom Contact Center integration from setup to teardown. Platform context is initialized early, a channel item is built, and the service or client instance is obtained. Listeners or delegates are registered next, and then the flow starts. The integration handles engagement state changes and context switching, and finally it ends the flow and releases its resources. The Zoom plugin for Claude gives this sequence as the common lifecycle pattern in its `build-zoom-contact-center-app` skill.